Where does the clicking happen? That question settles which GUI tool a Claude Platform agent should get. A job that moves across multiple desktop apps, checks something visually, or drives older software offering no API needs arbitrary GUI interaction, and when nothing more specific fits, it calls for the computer use tool, type `computer_toolset_20260801`. A job confined to webpages from start to finish is better matched by the browser use tool, type `browser_toolset_20260801`.